**Can someone just give me a prompt that works for a postmortem in Claude Cowork?**

Here is one written for a checkout incident:

```
From #inc-2026-04-22-checkout-5xx, reconstruct the sequence of events with timestamps, write the customer impact summary, identify the root cause and contributing factors, and draft the postmortem in our template with owners on every action item. Be blameless: describe what the system did, not who made a mistake.
```

Swap in your own incident channel name. For Claude to read that channel, add the Slack connector, and put your postmortem template in the working folder so that "our template" points to a real file. The prompt works with or without the Engineering plugin and its `/incident-response` skill.